**Deadlines for forwarded dialogs in Claude Code**

Claude Code sometimes forwards a dialog to a remote client, such as Remote Control or an SDK host, and waits there for an answer. The `dialogExpiry` setting, available from Claude Code v2.1.224, sets how long that wait can last. It also sets the deadline for the approval dialog that appears for a held cross-session message. From v2.1.236, the same deadline applies to one more dialog in some sessions: the Fable usage-credits consent prompt that appears mid-session.

What happens at the deadline depends on the dialog. An unanswered Fable consent prompt ends the turn. Any other covered dialog is canceled, and Claude Code continues with that dialog's no-action default.

The value is a string with four choices: `"60s"`, `"5m"`, `"10m"` and `"never"`. The default is `"5m"`, and `"never"` disables the deadline.

```json
{
  "dialogExpiry": "10m"
}
```

The key belongs in user settings (`~/.claude/settings.json`) or in managed settings, which an organization deploys. For a single session, the environment variable `CLAUDE_CODE_USER_DIALOG_TIMEOUT_MS` takes precedence over it. On v2.1.232 or later, `/config` has a **Dialog expiry** row that writes the key to user settings. Claude Code hides that row while managed settings or the `--settings` flag set the key.

Permission prompts and `AskUserQuestion` questions fall outside the setting. They run through their own flows, so no value of `dialogExpiry` changes how long they wait.